The mcp-builder skill's best practices reference, published in Anthropic's `anthropics/skills` repository, describes what an MCP server's error messages should contain and what they should leave out. Messages should be helpful and specific, and they should suggest next steps. They should not expose internal implementation details. The reference adds a rule about the server's own state: resources are to be cleaned up properly on errors.